# Adding a policy layer to self-hosted Managed Agents sessions

Claude Managed Agents divides its work between two places. The agent loop runs on Anthropic's servers, while the agent's tool calls execute in a separate sandbox. That separation is the security boundary Managed Agents sets for itself. A self-hosted environment changes who operates the second half: the sandbox runs on machines that you control.

The OpenShell demo in the anthropics/claude-quickstarts repository, found at `managed-agents/self-hosted-sandboxes/openshell`, builds on that arrangement. Each session gets its own NVIDIA OpenShell sandbox on your hardware, and a policy that you write in `policy.yaml` confines the session's tools. The result is a further layer of control over the part of the system you already run.

OpenShell is an open source runtime for agents, licensed under Apache 2.0. It refuses any file or network access that `policy.yaml` does not allow, and it records its network decisions in logs. Enforcement happens outside the agent's process. The policy's reach ends at the edge of the sandbox, however. `web_fetch`, `web_search`, and MCP servers run on Anthropic's side, so their traffic never passes through the policy.

Sessions reach the sandbox through a queue. A self-hosted environment is a work queue from which your own machines claim sessions, and the host watches it with `ant beta:worker poll`. When the poller claims a session, it hands off to the script named by its `--on-work` option. That script runs the worker, `ant beta:worker run`, inside the OpenShell sandbox belonging to that session. The poller therefore stays on the host, and the worker operates under the policy.